**The `dreaming-2026-04-21` beta value**

`dreaming-2026-04-21` is the value that Anthropic's sample requests place in the `anthropic-beta` header when fetching a dream, paired with `2026-10-21` in `anthropic-version`. A dream is the Claude API's asynchronous job for writing a reorganized memory store, offered in research preview. Those two headers and a third, `anthropic-workspace-id`, are all marked optional. They are the headers accepted by the Get a Dream endpoint, `GET /v1/dreams/{dream_id}`.